Tracing the history of an antique clock sends an auction house's research agent through search after search. It has basic search tools, and the developer wants evidence before changing how they're called.

Programmatic tool calling has measured results for this kind of work. It lets Claude write code that calls tools in a code execution container and filter or process data before it reaches the context window. On agentic search benchmarks such as BrowseComp and DeepSearchQA, which test multistep web research and complex information retrieval, adding it on top of basic search tools raised performance by an average of 11 percent while using 24 percent fewer input tokens. Those figures are benchmark results rather than measurements of the auction house's own agent.

To try it on the Claude API, the developer includes the code execution tool at `code_execution_20260120` or later and sets `"allowed_callers": ["code_execution_20260120"]` on the custom search tools.